A `tid` match in an Anthropic federation rule is defense in depth for Azure workloads that use Workload Identity Federation with Microsoft Entra ID. The federation issuer's URL already pins the tenant. Adding `claims.tid` with your tenant ID guards against configuration drift if the issuer record is edited later. It doesn't identify a specific workload, so pair it with an `oid` match:

```json
{
  "claims": {
    "oid": "9f8e7d6c-1a2b-3c4d-5e6f-...",
    "tid": "<TENANT_ID>"
  }
}
```